**Decision guide: four questions to ask when evaluating Factory**

An engineering organization that is considering Factory can check its needs against what Factory's Claude Marketplace listing states.

**1. Does the product match the goal?** Factory is a Claude-powered platform for autonomous software engineering. By its listing's account, it helps enterprises build and run production software on a continuous basis through "governed autonomous engineering." An organization looking for that kind of ongoing engineering work is the audience the listing describes.

**2. How is the autonomous work kept under control?** Three mechanisms are named for maintaining control: approvals, policies and audit trails. An evaluator who wants oversight of autonomous engineering can start by examining those three.

**3. Will it fit the existing tools and infrastructure?** Jira, Notion, Slack and GitHub are the connections that the listing names, and it indicates that there are more. Deployment is possible locally, in the cloud and in CI/CD, the automated pipelines for continuous integration and delivery, with other locations also indicated. A team that depends on a tool or location outside these named examples would need to ask whether it is covered.

**4. What is the purchasing route?** Factory is sold through the Claude Marketplace, where its listing offers a "Request to buy" option. An organization that already has an Anthropic commitment can apply that commitment to Factory. The listing invites organizations to contact the team to find the right path for them.